**So I got a `session.error` saying the agent couldn't authenticate to our MCP server. I figured that's a one-shot attempt at startup and the connection is dead for the whole session. True?**

Authentication gets another attempt. In Claude Managed Agents, when an invalid vault credential causes an MCP auth failure, the session still exists, and auth is retried on the next `session.status_idle` -> `session.status_running` transition. That is the point where the session goes from sitting idle to running again. The retry is tied to that status change, so look for the outcome after the session next moves from idle to running. Keep in mind that `vault_ids`, the list of credential vaults attached to the session, can only be set when the session is created.